# Design note: where credentials can escape in an Anthropic Terraform setup

This note records how our configurations hand credentials to the Anthropic Terraform provider on the Claude API. Two exposure paths shaped the design.

**Path one: plan files.** Whatever is written in a provider block is copied into plan files as well. An API key or token placed there travels with each plan, so our provider blocks never contain one.

**Path two: the runner's environment.** The Anthropic provider isn't the only reader of a job's environment. Provisioners, external data sources, and other providers in the same configuration can read credentials from it too. For that reason, no shared runner holds a long-lived organization admin credential.

**What we use in their place.** The choice follows who runs Terraform:

- Pipelines and other automation use Workload Identity Federation, where a workload exchanges its identity token for an access token under a federation rule.
- Engineers running Terraform at their own terminals use a profile, a named credential that `ant auth login` creates.

**Naming a credential without embedding it.** A provider block can refer to a profile by name:

```hcl
provider "anthropic" {
  alias           = "admin"
  organization_id = var.organization_id
  profile         = "admin"
}
```

Only the word `admin` appears in the block. Setting `profile` also fixes which identity the block uses: it always takes that profile and ignores any other credential in the environment. The profile in this example comes from `ant auth login --profile admin --scope org:admin`, and organization resources select the block with `provider = anthropic.admin`.